An IT lead is planning next year's hardware purchases while more of her colleagues run AI agents on their own machines, and she wonders whether laptops are still the right place for that work. Bradley Axen, Head of AI Capabilities at Block, raised the same concern in an Anthropic interview published October 8, 2026. He found it surprising how much an employee can do on a laptop when not paying attention, including things "you assume humans won't do because they know not to." His opinion is that a lot of the future of work is remote workstations. He gave two reasons: remote workstations are easier to secure, and they help with other problems that large language models have, such as filling up disk space.